A developer at a customer-survey company needs somewhere to upload the team's response files, and also wants to drop a short README and archive a few older objects while working in the same Google Cloud Storage bucket. Everything of interest sits in a folder whose name matches the company's Anthropic organization ID.

This bucket serves customer-owned storage in Enterprise Frontier Safeguards (beta), which keeps a workspace's Sealed Safety Data in the customer's own cloud account. Inside the folder named after the organization ID, don't change, move, delete or add objects. That rules out both the README and the archiving. One exception exists: the team's response files, which go under `review-responses/` within that folder. For the organization ID `8a3f2c1e-5b7d-4e9a-a1c6-2f4e8d0b7c35`, the location in the bucket is:

```
8a3f2c1e-5b7d-4e9a-a1c6-2f4e8d0b7c35/review-responses/
```

The upload script should write only beneath that path.